# Briefing: Andy Fang's Advice for Engineering Leaders and New Grads

**Setting.** Boris Cherny, creator of Claude Code at Anthropic, closed his Office Hours interview with DoorDash co-founder and CTO Andy Fang by asking what he would tell engineering leaders at other companies and what he would tell new graduates.

**Background.** Earlier in the conversation, Cherny said that coding speed had once been the limit on delivery, and that this limit set team structure, process, org reviews and the cadence of check-ins. Engineering is now fast enough, in his view, to force a rethink of all of these. Cherny also credited DoorDash with adopting AI in coding interviews early, before even Anthropic, he thought.

**For leaders: use AI personally.** Fang gave two reasons. It lets a leader encourage teams to use AI, and it builds empathy for the anxiety or stress that engineers may go through as they change how they work. He called the shift "kind of an identity crisis in some ways" for engineers attached to the craft of their code. The best route to understanding, he said, is to play with the tools, which shows how powerful they are and how drastically one's workflow must change.

**For leaders: encourage written artifacts.** Fang repeated a point that he had made earlier: in his opinion, shared written artifacts are the most scalable way to distribute learnings. As a byproduct, the company ends up with artifacts that agents can read.

**For new grads.** Fang's message was to "stay curious, play around with the tools." He said DoorDash is excited about graduates who grew up with this way of working and who can surprise it with uses of technology that it had not thought possible.